**Reacting to a new working directory during a session**

Registering an additional working directory in the middle of a session triggers a hook event in the Claude Agent SDK for TypeScript. This lifecycle event entered the control protocol with release 0.3.219, which lets a host respond when a running session gains a directory. The event to hook into is called `DirectoryAdded`.